**Q: I never added GitHub to our allowed domains, yet Claude Tag is running git commands from a Slack channel. Is something misconfigured?**

Nothing is wrong. In an Anthropic-hosted environment, a channel session's GitHub API requests and git operations take their own route through a dedicated GitHub proxy. The usual network controls don't govern that traffic: a credential's allowed websites, an allowed domain, and the environment's network access setting have no say over it. Editing those settings is therefore not how you manage this GitHub traffic.

The GitHub proxy keeps the GitHub credential outside the sandbox where Claude works. It also applies restrictions of its own to pushes and to GraphQL, and it limits API requests to the repositories an admin granted to the channel.